The `model` filter works on one of the two list endpoints in the Claude Rate Limits API. `/v1/organizations/rate_limits`, which reports organization-level limits, supports it and returns only the entry containing the given model ID or alias. `/v1/organizations/workspaces/{workspace_id}/rate_limits`, which reports a single workspace's limits, doesn't accept it. On the workspace side, each `model_group` entry still has a `models` list that shows which models the entry covers.